**Q: If Claude Code says "Unknown command", that means the command doesn't exist, right? I typed one a coworker uses daily and got that.**

On older versions, that message could also mean the command exists but is turned off for your setup. A command can be off because of your provider, the way you signed in, or an environment variable such as `DISABLE_TELEMETRY`. Claude Code 2.1.326, released November 16, 2026, improved this: commands that are off for one of those reasons say why instead of printing "Unknown command". Check `claude --version`, and if you are on an earlier release, update and type the command again. If it's disabled for one of those reasons, the message will give it.